A newly hired finance associate at a company with no consistent labels in TRES Finance wonders what the suggested consolidation rules will be called. When an organization has no clear naming pattern, the `tres-rollup-rules` skill in the TRES Finance plugin for Claude Code names rollup rules `<wallet name> - <asset symbol> - <direction> <fees label>` and appends ` (<interval>)`. The fees label follows the rule's `fees` setting: `fees: ONLY` becomes `fees`, `fees: INCLUDE` becomes `include fees` and `fees: EXCLUDE` becomes `exclude fees`. The skill's example is:

```
EVM Exec Wallet 1 - ETH - outflow fees (monthly)
```

When a single discriminating filter, such as a known method, defines the rule, the skill folds it into the name, as in `… - LP exits (daily)`.